After a three-day product summit on Zoom Events, marketing analyst Kwame has to write the wrap-up. He wants attendance figures, survey results, registration numbers and the chat logs, and he would rather fetch them by API than export each one.

One pair of Zoom classic OAuth scopes covers all of that. The Zoom plugin's classic scopes reference, in Anthropic's knowledge-work-plugins repository, lists `zoom_events_reports:read` and `zoom_events_reports:read:admin`, the permissions an app requests to view Zoom Events reports. Each is associated with the same six APIs: Get session attendance report, Get custom report, Get chat transcripts report, Get event survey report, Get event attendance (Live or Lobby) report, and Get event registrations report.

Kwame can therefore compare event-wide attendance with per-session attendance, read survey answers and chat transcripts, and count registrations under a single scope name.